**Cleaning old Anthropic entries out of an allowlist**

An IP allowlist or firewall set up to admit Anthropic's requests may still hold `34.162.46.92/32`, `34.162.102.82/32`, `34.162.136.91/32`, `34.162.142.92/32`, or `34.162.183.95/32`. Each of these entries should be removed, because Anthropic has stopped sending outbound traffic from them. Anthropic classes all five as phased-out IP addresses.